# How an invalid OAuth token looks in `-p` runs and Agent SDK programs

A Claude Code command run non-interactively with `-p`, or an Agent SDK program, prints a message starting with `Failed to authenticate` when its OAuth token is no longer valid. Two wordings cover revocation and one covers expiry:

```text
Failed to authenticate: OAuth token revoked. Please log in again or contact your administrator.
Failed to authenticate: OAuth token revoked. Set CLAUDE_CODE_OAUTH_TOKEN to a new token from `claude setup-token`, or unset it and run `claude auth login`.
Failed to authenticate. API Error: 401 OAuth access token has expired ...
```

All three carry the same structured error code, `authentication_failed`.